**Finding out why cache reads went to zero**

Sometimes an application using prompt caching on the Claude API sees its cache reads drop to zero, and nothing in the requests looks different to the developer. Since caching savings last only while the prefix (the repeated start of the prompt) remains identical, the useful question is what changed. The Claude API's tool for answering it is cache diagnostics.